**A `403` when uploading to, or choosing a version of, a member's plugin**

The Claude Enterprise Plugins API answers `403` when asked to upload a version to a plugin in a member's personal marketplace, or to choose which version it serves. Selecting the served version is reserved for the owner in claude.ai, as is managing shares, which define who can use the plugin. Still open to the API are reading details, downloading files and, where the marketplace source is `manual` rather than Git, deletion. Plugins under these rules are member-owned and show `user` in `owner.type`.